A transaction comparables slide, according to the pitch-deck skill's content mapping reference in Anthropic's anthropics/financial-services repository, typically contains four things. The first is a transaction table with date, target, acquirer and deal value. The second is a pair of valuation multiples, EV/Revenue and EV/EBITDA. Summary statistics for those multiples (mean, median, high and low) come third, and the fourth is an implied valuation for the subject company.